Timing decides whether you can keep using an existing Google Cloud project for requests that shouldn't receive zero data retention (ZDR). If you haven't yet accepted the Platform Zero Data Retention terms for Claude Models on Google Cloud (Google managed), a new project is avoidable: have your Anthropic account team keep ZDR off the linked project that those requests run in. The trade-off is that the 30-day retention requirement of its models then applies to the project as a whole. Hold off on accepting until you have their confirmation.